Brands, products, creatives, competitors, and briefs each appear in the tool names of one Claude advertising plugin. Brand-named tools are `add_brand`, `get_my_brand`, `clear_my_brand`, `compare_brands`, `get_brand_ads`, and `get_brand_stats`. Product-named tools are `add_product`, `list_my_products`, and `remove_product`. Also listed are `list_my_creatives`, `find_competitors`, and `generate_brief`. All twelve are among the tools of AdWhispr Ads in the Claude marketplace.